Before a C++ app can send or receive meeting chat through Zoom's Windows Meeting SDK, it needs a chat controller. The chat example shipped with the Zoom plugin, a partner-built plugin in the anthropics/knowledge-work-plugins repository, obtains one from the `IMeetingService` passed into its setup function and keeps it in a global variable. A null result is logged as "Failed to get chat controller" and setup stops there. The object being fetched is an `IMeetingChatController`, and the call that supplies it is `meetingService->GetMeetingChatController()`.

```cpp
IMeetingChatController* g_chatController = nullptr;

void initializeChat(IMeetingService* meetingService) {
    g_chatController = meetingService->GetMeetingChatController();
    if (!g_chatController) {
        std::cerr << "Failed to get chat controller" << std::endl;
        return;
    }
}
```